**Is there a Udemy plugin for Claude? I'd like to look for training material without leaving the chat.**

Yes. Udemy Business is listed in the Claude plugin marketplace at claude.com/marketplace/plugins/udemy-business. Its tagline reads "Search and explore skill-building resources," and the listing has an "Add to Claude" link for adding it, which opens in a new tab. The name on the listing is Udemy Business, and Udemy calls the product behind it Udemy Business MCP. Udemy describes it as a way for employees to discover and access courses, and the plugin's tools include `search_courses` and `search_learning_paths`.